**Q: My app sends Claude similar requests all day, and the output quality swings a lot. How do I make it more consistent?**

Give Claude a clear framework to work within. You can build one from quality guidelines, process steps, or both. Quality guidelines list the qualities the output should have, such as "List all portion sizes in grams" in a meal plan prompt. Process steps tell Claude how to get there, such as calculating calories first, then figuring out macros, then planning meal timing.

Whichever combination you use, being specific helps produce consistent, high-quality results instead of leaving the outcome to chance. A bare request lets length, structure and content vary, while a prompt with guidelines or steps directs Claude toward the output you need.